**A teammate asked for more usage credits, so I raised his limit through the API. His request still says pending. Did my call fail?**

A pending status doesn't mean the call failed. In the Claude Enterprise Admin API (public beta, Enterprise plans with usage credits enabled), setting a limit directly with `POST /v1/organizations/spend_limits` writes the limit but leaves the member's pending spend limit increase request untouched. An increase request is the member's submitted ask for a higher limit, and it has its own status. To resolve it with approval, call `POST /v1/organizations/spend_limit_increase_requests/{id}/approve`. That endpoint writes the same per-user spend limit row as the direct call and also moves the request to `approved`.